**What numbers should my throttle use?**

*Adding client-side throttling to an Admin API integration for Claude Enterprise. Is the limit counted per endpoint?*

It isn't per endpoint. Plan for two budgets. Invite creation has its own limit of 1,200 requests per hour. The other Admin API endpoints share one limit of 100 requests per minute for each organization, so calls that list members, read groups and fetch custom roles all draw on the same allowance. A request over either limit returns 429 Too Many Requests. For member and invite lists, a larger `limit` parameter (the maximum is 1,000, the default 20) fetches the same data in fewer requests.